Step 4 of the clinical-trial-protocol skill in Anthropic's anthropics/healthcare repository opens with a check. Claude is told to read `waypoints/02_protocol_metadata.json` and verify that `step_3_status` is "completed", that `waypoints/02_protocol_foundation.md` exists and that `waypoints/03_protocol_intervention.md` exists. If Step 3 is not completed, Claude is to display this error and exit:

```
Error: Step 3 must be completed before Phase 4.
Phase 3 status: [current status]

Please complete Step 3 first to generate intervention details (Sections 6-7).
```